To load Application Default Credentials and settings such as `ANTHROPIC_GOOGLE_CLOUD_PROJECT`, `ANTHROPIC_GOOGLE_CLOUD_LOCATION`, `ANTHROPIC_GOOGLE_CLOUD_WORKSPACE_ID`, and `ANTHROPIC_GOOGLE_CLOUD_BASE_URL` for Claude Models on Google Cloud (Anthropic managed), a Java developer uses `GoogleCloudBackend.fromEnv()`. Go has its own difference, which concerns custom token providers: the client keeps a supplied token cached up to its expiry, and the type it expects is `oauth2.TokenSource`.